**Q: I came across a Code with Claude session called "Stop babysitting your agents." Is that a talk about getting more out of Claude Code, or something else?**

Yes, it is about getting more out of Claude Code. "Stop babysitting your agents" has its own Code with Claude session page on claude.com, and that page describes the session as "A walkthrough of the workflows Claude Code engineers use to get the most out of the agent." The description opens with the line "Stop babysitting your AI and start orchestrating it," which frames the session as a move from babysitting an AI to orchestrating it. The workflows it covers are the ones that Claude Code engineers use themselves.